`anthropic.BetaManagedAgentsWebFetchToolConfigParams` holds the settings of the web fetch tool in the Claude Managed Agents agent toolset, as modeled by the Go SDK's beta types. Giving its `Enabled` field the value `anthropic.Bool(false)` switches web fetch off for the agent. A pointer to the struct goes into `OfWebFetch` of an `anthropic.BetaManagedAgentsAgentToolConfigParamsUnion`, the element type of the toolset's `Configs` slice.

```go
Configs: []anthropic.BetaManagedAgentsAgentToolConfigParamsUnion{
    {OfWebFetch: &anthropic.BetaManagedAgentsWebFetchToolConfigParams{Enabled: anthropic.Bool(false)}},
},
```